Markup for the Claude sign-in button in Claude Platform OAuth (beta) consists of one `<a>` element with the class `claude-button`. Inside it come the inline Claude logo SVG and then the words. The logo's path data is shortened to `...` below.

```html
<a class="claude-button" href="/auth/claude">
  <svg xmlns="http://www.w3.org/2000/svg" viewBox="0 0 24 24" width="20" height="20" aria-hidden="true">
    <path fill="#D97757" d="..."/>
  </svg>
  Sign in with Claude
</a>
```

This HTML depends on the Claude button CSS, the style rules for `claude-button`, to display correctly.